**Pull request review that knows the whole codebase**

On a mobile games team, Daniel is the only senior reviewer, and pull requests pile up waiting for him. Reading a diff in isolation, he sometimes misses that a change breaks something three folders away. He wants both logic bugs and security problems examined when a pull request comes in.

Code Review is the pull-request layer among Claude's security tools. It runs a multi-agent review, with several agents examining the change, that covers correctness as well as security and uses full codebase context.

Code Review is available on Team and Enterprise plans, so Daniel needs his organization to be on one of those. It differs from the Claude Security plugin's GitHub Actions job, which is the deep-scan option for pull requests and runs a multi-agent vulnerability scan of the pull request's changes.